When a customer closes their account on a survey-analysis platform, the back end should stop billing their Claude organization. The offboarding job already calls the Claude API as the app's operator service account, and the developer would prefer to reuse that credential.

Linked billing in the Claude Platform OAuth beta has an unlink endpoint for this: `POST /v1/user_profiles/{id}/unlink`, with your app's client ID in `oauth_app_id` and the beta header `user-profiles-search-2026-08-30`. It is an alternative to sending a revocation request to `auth.claude.com`, and it ends the same connections as a revocation sent with `user_profile_id`: every connection of your app on that profile. A connection is the record tying the customer's organization to the profile. The response contains `revoked_connection_ids`, and that list is empty when no connection was active.